To see how a team handles its tasks in Common Room, a manager needs both what reps closed out and what is on their plates now. For closed-out work, the manager-report skill of the Common Room plugin uses `tasksMarkedDone` (segment tasks completed) and `tasksDisqualified` (segment tasks disqualified), which accept `rep`, `team`, `segment` or pair groupings. Current load comes from the latest daily snapshot of assigned tasks, exposed as `tasksOpen` and `tasksAssigned`. These two accept `time.asOf` and break down by `rep` or `team`.